Devraj maintains internal tooling on a laptop where he has never set up SSH keys for GitHub. Earlier he saw the notice `SSH not configured, cloning via HTTPS` in Claude Code. Now, when he updates a plugin from the `/plugin` panel, he gets an SSH error instead.

Claude Code has an environment variable for an SSH error that appears when you install or update a plugin: `CLAUDE_CODE_PLUGIN_PREFER_HTTPS`. Set it to `1`. Where you set it matters, because it belongs in the shell you start Claude Code from. `/plugin` runs inside a session, so Devraj sets the variable first and then launches the session from that same shell:

```shell
export CLAUDE_CODE_PLUGIN_PREFER_HTTPS=1
claude
```

Once the session is open, he types `/plugin` at the Claude Code prompt and repeats the install or update that produced the SSH error.